Go developers looking for a `RunOne` method on the self-hosted Claude Managed Agents worker will not find one in the SDK. A webhook-driven drain instead claims work with a poller configured for four behaviors: non-blocking polls (`BlockMs: param.Null[int64]()`), re-claiming items leased to a dead worker (`ReclaimOlderThanMs: param.NewOpt[int64](2000)`), stopping when the queue is empty (`Drain: true`), and leaving the stop call to the item handler (`AutoStop: param.NewOpt(false)`). These fields, along with `EnvironmentID` and `EnvironmentKey`, go in `environments.WorkPollerOptions`, which is passed after `ctx` and `client` to `environments.NewWorkPoller`.